Every Friday, the bookkeeper at a two-person design studio jumps between a banking window and a Claude conversation, copying figures from one into the other. He wants the numbers to be available where he is already working.

Whether the Grasshopper Bank connector solves this depends first on where the studio banks. This MCP server, a link between Claude and the user's banking data, is purpose-built for Grasshopper Bank customers. If the studio is one of them, the connector brings its banking data into Claude workflows without switching tools, which addresses the back-and-forth he is tired of. He finds it in the Claude marketplace on claude.com, on the page titled Grasshopper Bank, where the "Add to Claude" button appears.